# Code review: an activity log for subagents and denied tools (TypeScript Agent SDK)

The submitted code tries to label subagent output and count denied tool calls.

```typescript
import { query } from "@anthropic-ai/claude-agent-sdk";

let denied = 0;
for await (const message of query({
  prompt: "Refactor the parser",
  options: { includePartialMessages: true },
})) {
  if (message.type === "stream_event" && message.parent_tool_use_id) {
    console.log("subagent output", message.event);
  }
  if (message.type === "system" && message.subtype === "permission_denied") {
    denied++;
    console.log(message.tool_name);
  }
}
```

**The first branch never runs.** On `SDKPartialAssistantMessage`, `parent_tool_use_id` is always `null`, since only the main session produces stream events. Read `agent_id` and `parent_tool_use_id` from complete messages, or enable `forwardSubagentText` so that subagent text and thinking arrive as complete messages.

**`denied` can undercount.** `SDKPermissionDeniedMessage` exists so a UI can display a denial made without an interactive prompt at the moment it happens, ahead of the `is_error` tool result. It is best-effort: now and then a denial is recorded with no event. It also leaves out, in every configuration, denials decided on the `PreToolUse` hook path, both when the hook refuses the call and when a deny rule overrides the hook's allow or ask. Take the total from `permission_denials` on the result message, the authoritative record.

**The log line drops useful fields.** Besides `tool_name`, the event has `tool_use_id` and `message`, the rejection returned to the model. The optional `agent_id` is the subagent ID when the call originated in a subagent, which gives this log its attribution for denials. The optional `decision_reason_type` names the deciding component, such as `"rule"`, `"mode"`, `"classifier"` or `"asyncAgent"`, and `decision_reason` adds a human-readable explanation when one is available.